A user who doesn't want every run of a scheduled task in Claude Desktop on 3P to ask about the same MCP tool can grant a standing approval when the prompt offers one, and later runs of the task then call the tool with no prompt. The offer applies to tools without a `toolPolicy` entry, meaning that the administrator set no permission for them. Its label depends on the tab: **Always allow** in the Code tab, **Allow for all scheduled runs** in the Claude tab.